Claude Fable 5.1 drives a genealogy agent on Claude Models on Google Cloud (Google managed). It reads a census record, reasons about it and picks the next archive to search. A partner now asks for a copy on Microsoft Foundry (hosted on Azure).

The agent depends on interleaved thinking, Claude's reasoning between tool calls. Ten models have it Available through the Messages API on Google Cloud (Google managed) and on Microsoft Foundry (hosted on Anthropic), yet are not listed for Microsoft Foundry (hosted on Azure):

* Claude Fable 5.2, 5.1 and 5
* Claude Mythos 5.2, 5.1 and 5
* Claude Opus 5.6, 4.7 and 4.6
* Claude Sonnet 4.6

Claude Fable 5.1 is among them. The partner can keep that model by using the Anthropic-hosted Foundry option, or stay Azure-hosted and switch to a listed model such as Claude Opus 5.5.